The contact-center/web skill in the partner-built Zoom plugin (Anthropic's knowledge-work-plugins repository) chains to three other skills, meaning that it points to them for related work. It sends in-client app APIs and auth flows to zoom-apps-sdk, identity and OAuth to oauth, and the cobrowse workflow to cobrowse-sdk. For operations, the skill links to its RUNBOOK.md, described as a "5-minute preflight and debugging checklist."